**One onboarding method for a 700,000-line codebase**

A codebase of 700,000 lines at MacCoss Lab comes with a methodology for bringing new developers on board, and according to the Claude Resources page that methodology works on Claude Code too. The person who carried it over to Claude Code was Brendan MacLean. He is a Claude Developer Ambassador, and the lab takes part in the Claude for Open Source program run by Anthropic.